**Minimal Terraform for a Claude Managed Agents coding agent with no web tools?**

Use `anthropic_beta_agent` from the `anthropics/anthropic` provider, which is in beta and may have breaking changes:

```hcl
resource "anthropic_beta_agent" "assistant" {
  name  = "Coding Assistant"
  model = { id = "claude-opus-5-6" }
  tools = [{
    agent_toolset_20260401 = {
      default_config = { permission_policy = { auto = {} } }
      configs = [
        { web_fetch = { enabled = false } },
        { web_search = { enabled = false } },
      ]
    }
  }]
}
```

The `model` argument is an object holding the model ID, here `claude-opus-5-6`. The two `configs` entries turn off `web_fetch` and `web_search`, and `default_config` sets the toolset's permission policy to `auto`. Plan for one consequence in your application: under `auto`, a tool call can pause until your client approves or denies it, so the client needs a way to give that decision.